Writing test fixtures, a QA engineer called Dmitri needs a realistic sample of what a Model Context Protocol (MCP) server sends back when a client asks for a file that isn't there. Until now he has guessed at the shape.

MCP proposal SEP-2164, created on 2026-01-28, gives the full JSON-RPC response:

```json
{
  "jsonrpc": "2.0",
  "id": 2,
  "error": {
    "code": -32602,
    "message": "Resource not found",
    "data": {
      "uri": "file:///nonexistent.txt"
    }
  }
}
```

The `error` object holds three parts. Its `code` is `-32602`, JSON-RPC's Invalid Params, which the proposal makes mandatory for a missing resource. The `message` in this pattern reads "Resource not found". The `data` field carries the `uri` that failed, which the proposal says SHOULD be included. Dmitri can use this as his fixture, checking it against the current MCP specification, since the Final SEP does not reflect later changes.